"I only want to swap the model name," says a developer planning to upgrade a podcast show-notes writer from Claude Opus 4.6 to Claude Opus 5.6. Her Python requests to the Claude API reserve a fixed number of tokens for reasoning with `thinking={"type": "enabled", "budget_tokens": 10000}`.

A name swap alone would fail. That argument turns on extended thinking, and Claude 4.7 and later models, Claude Opus 5.6 among them, answer `thinking.type` of `"enabled"` with a 400 error. The requests have to use adaptive thinking, in which Claude thinks when the request calls for it, before they reach the new model:

```python
thinking={"type": "adaptive"},
output_config={"effort": "high"},
```

The value `"high"` is an example; the level should come from her own evaluations. Claude Opus 4.6 allows a rollback by restoring the budget between turns. Claude 4.7 and later models offer no rollback, since they reject `"enabled"`.